At the agency where Adaeze builds mobile apps, developers work through the company's Claude apps gateway, and each has a cap on spending. She has been keeping a rough tally in a notes file to guess how close she is to hers.

Claude Code can show this directly. Version 2.1.251 (August 28, 2026) added a Spend limit bar to the `/usage` command, so Adaeze types `/usage` in her session and reads the bar. For a figure that stays in view, the same release added a status line field named `rate_limits.spend_limit`, which she can use in her status line.

Both additions were made for developers behind a Claude apps gateway with spend limits, which is her setup. If the bar is missing, `claude --version` tells her whether her install is older than 2.1.251.